# Telling model-change errors apart in Claude Managed Agents

Several model problems in Claude Managed Agents (beta) produce a 400 error. The quickest way to separate them is to ask which request was rejected. In the entries below, an advisor is a second model that an agent consults, a listed agent is one that another agent names in its list of agents, and a session override is a model supplied when a session is created.

**The agent update was rejected.** Two causes are worth checking. The request may set a retired model on the agent. Or the agent may have an advisor that doesn't form a valid pair with the new model, in which case the advisor's model must be changed within the same update.

**Session creation was rejected.** Look at three places: the model of the agent version in use, that version's advisor model, and the agents it lists. A retired model in any of them returns a 400 error. For the first two, update the agent, resend the model settings worth keeping, and pin the new version if sessions are created with a version pin. For a listed agent, update the listed agent first, then update the listing agent so that its list references the new version.

**Session creation with an override was rejected.** An override that names a retired model returns a 400 error. An override that names a supported model works in the opposite direction: it replaces the agent's retired model for that one session.

**No 400 error, but turns fail.** An existing session whose model was retired reports a `session.error` event of type `model_request_failed_error` on each new turn. A session can't change its model, so create a new one with the updated agent.

Some of these details differ on Amazon Bedrock.